# Code review: porting a review-notices call to Claude Platform on AWS

A pull request moves a script that calls List Review Notices, the beta Claude API endpoint for Anthropic's compliance review notices, from `api.anthropic.com` to Claude Platform on AWS. The submitted version reads:

```bash
curl https://aws-external-anthropic.api.aws/v1/compliance/review/notices \
    -H 'anthropic-version: 2026-10-21' \
    -H "Authorization: Bearer $ANTHROPIC_API_KEY"
```

**Hostname.** The region is missing. Claude Platform on AWS places it between `aws-external-anthropic` and `api.aws`, giving `aws-external-anthropic.$AWS_REGION.api.aws`.

**Authorization line.** This header is left over from the direct host. The AWS form of the request is signed with AWS SigV4, so please replace the bearer header with curl's `--aws-sigv4` option.

**Credentials.** The access key ID and secret access key go in `--user`, separated by a colon. The session token travels separately, in an `x-amz-security-token` header.

**Workspace.** Nothing here says which workspace the request is for. The AWS pattern does that with an `anthropic-workspace-id` header.

The version header can stay. With those changes the command becomes:

```bash
curl https://aws-external-anthropic.$AWS_REGION.api.aws/v1/compliance/review/notices \
    -H 'anthropic-version: 2026-10-21' \
    --aws-sigv4 "aws:amz:$AWS_REGION:aws-external-anthropic" \
    --user "$AWS_ACCESS_KEY_ID:$AWS_SECRET_ACCESS_KEY" \
    -H "x-amz-security-token: $AWS_SESSION_TOKEN" \
    -H "anthropic-workspace-id: $ANTHROPIC_AWS_WORKSPACE_ID"
```

`$AWS_REGION` now occurs twice, once in the hostname and once in the signing string.